Redirect URIs for a Linked billing app (Claude Platform OAuth, beta) must, at publishing, be on the homepage's hostname without a leading `www.`, or on a subdomain of it. With a homepage at `https://www.example.com`, both `example.com` and `auth.example.com` qualify. There are two exceptions. Local redirect URIs on `localhost`, `127.0.0.1`, or `[::1]` are exempt, and the rule doesn't apply when domains that your organization has already proven cover the homepage and every non-local redirect URI. Separately, publishing is blocked until client authentication is set up.